Claude for Manufacturing's daily-production-report skill checks, before reporting OEE, that total count equals good plus scrap plus rework. Total count matters because it is the denominator of the quality component:

```
Quality = good count / total count
```

According to the skill's OEE reference, a mismatch between the total and the sum of the three counts means that two data sources disagree. The skill tells Claude to report the discrepancy when it finds one.